Lena, a controller at a consulting firm, keeps Claude costs in check by posting reminders in the company chat asking people to "go easy this month." She wants an enforced cap, and she wonders whether she can set one herself since she isn't an Owner of the account.

Claude Enterprise offers spend limits for managing an organization's consumption, and they are available on both self-serve and sales-assisted plans. They are configured in Organization settings > Usage. Three kinds of people can set them: Owners, Primary Owners, and members with a custom role whose Billing permission is set to "Can manage". So Lena doesn't have to be an Owner. If her custom role has Billing at "Can manage", she opens Organization settings > Usage and sets the limits; otherwise, someone who holds one of those roles has to do it.